Who takes part and where the trial runs each get their own row in the protocol summary. For participants, Claude records the enrollment target written as N=X, the age range, whether they are healthy volunteers or patients, and key inclusion and key exclusion criteria in 1-2 sentences apiece. For locations, it records single-site or multi-site status, the geography and roughly how many sites there are. These are the Study Population and Description of Sites rows of the Synopsis in Anthropic's clinical-trial-protocol skill, found in the anthropics/healthcare GitHub repository.